**Q: Is CLAUDE-SECURITY-RESULTS.md just auto-generated output like the other files from a Claude Security scan?**

No. The report spec of the Claude Security plugin for Claude Code calls the markdown report "the one artifact written as prose rather than generated." The Security Lead agent, which assembles the report from workflow findings, writes it because it is the file a human actually reads. The spec also pins down who that human is: an engineer who owns the scanned code, is busy, and will decide in about ninety seconds whether to act on each finding. `CLAUDE-SECURITY-RESULTS.md` is written for that specific reader, while the machine-readable companions come from a script.